**Unfamiliar lessons appearing mid-course**

A learner halfway through a Claude Academy course might find lessons or quizzes that are new or different, and these may have to be finished before the completion badge is issued. Starting from the beginning is never required, and previous quiz passes still count. For those who finished earlier, the badge remains valid and the course needs no repeat, barring an announcement from Anthropic saying otherwise. These rules govern what happens when Anthropic releases a course update.